A developer runs her test suite in a sandbox from inside a Docker container and has two complaints. One build command keeps producing violation reports for paths she already knows about and doesn't care to see, and she wonders whether the sandbox has a mode meant for containers.

Anthropic Sandbox Runtime (srt), a tool that enforces filesystem and network restrictions on processes at the OS level, has an option for each. `ignoreViolations` is an object that maps command patterns to arrays of paths where violations should be ignored, so she can key the noisy command's pattern to the paths it touches. `enableWeakerNestedSandbox` is a boolean, false by default, that enables a weaker sandbox mode for Docker environments. She switches it on in her srt configuration:

```json
"enableWeakerNestedSandbox": true
```

As the name says, the mode it enables is weaker than the normal sandbox.